The Contact Signals guide of the partner-built Common Room plugin, found in Anthropic's knowledge-work-plugins repository, attaches a follow-up check to two activity signals. It reads a visit to a documentation page as the contact researching a specific area, and it says to note which pages were visited. It reads a product login as the mark of an active user, and it says to check the frequency and recency of those logins.